**Optional fields of `claude_skill_downloaded`**

The `claude_skill_downloaded` activity of the Claude Compliance API records a member's explicit download of a skill's files. Its optional fields include:

- `scope`: "organization", "personal" or "unspecified", saying whether the skill is the organization's or a member's own
- `owner_user_id`: the member who owns the skill, unset for an organization-owned skill
- `plugin_id`: the plugin that carries the skill, if any
- `marketplace_id`: the marketplace of that plugin, if any
- `skill_name` and `skill_version`, the latter unset for an unversioned skill